**Timeline: sec-default from one Claude Code launch to the next**

`sec-default` is the built-in Claude Code mod that shields an organization's hooks, settings and permission rules from the plugins a person installs. This timeline follows its seat in the prepend tier, the organization's part of the plugin chain above a person's plugins.

**Before launch.** The person chooses how to sign in. That choice belongs to them.

**When hooks modules load.** Unless managed settings define `prependPlugins`, the CLI seats `sec-default` first in the prepend tier on a machine that has managed settings or a managed-mcp.json, for a Team or Enterprise organization, or wherever the HIPAA mod is on. With the HIPAA mod on, `sec-default` goes directly behind it.

**At a later reload.** A seat given by the machine's managed settings, the plan or the HIPAA mod lasts until the session ends. The plan may read differently at this point, for instance because an `apiKeyHelper` has appeared in the person's settings or because of another sign-in, and the mod keeps its seat all the same. The organization's own `prependPlugins` list is different: it still decides at every reload. The exception is a Cowork cloud session that asks its organization for its managed settings, where a list omitting the mod does not remove it.

**At the next launch.** If the plan was the only thing seating the mod, the seat now follows whichever sign-in the person used for this launch. Managed settings on the machine are what hold `sec-default` in place from one launch to the next.